The dashboard for a coding agent built on Claude shows bare grades, and the team cannot tell whether a low one reflects a weak answer or a harsh grader. The agent also has file tools that reach the folder where eval results are written.

Both details matter on a custom hillclimb results page, the extra page beyond `report.html` that Claude Platform's eval workflow allows when tuning an app round by round. Wherever the page shows a grade, it puts what the case expects and the grader's reasoning beside it, so a reader can judge the grade. There is one exception: expected answers are left off the page if the app under test can read the flow directory, where the page is stored. Since this coding agent can read that directory, its page omits the expected answers.